**Q: I've started using virtual cards for online purchases, and a friend told me the Privacy.com plugin for Claude can only look at cards I already have. So I'd still need to make new ones somewhere else, right?**

No, that's mistaken. The Privacy.com plugin in the Claude marketplace can create new virtual cards directly from Claude, and its listing names two kinds: Merchant-Locked cards and Single-Use cards. Its tool list includes create_card. The plugin also handles existing cards. According to the listing, you can manage card settings in bulk from Claude, which means changing settings across many cards, and you can track your spending patterns there as well.